**Stored data outlives the switch to a new key**

Prompts and responses retained before a key change still require the earlier encryption key, which is why a platform can't shut that key off when its successor is in place. It has to remain usable until it expires, because Anthropic depends on it for that data. The successor itself is simply another key that the platform creates and then saves by the method used for a new bucket. This is how key replacement works for Enterprise Frontier Safeguards (EFS), the beta feature on Claude Models on Google Cloud (Google managed).